Luis is rebuilding conversation history from a database for a warehouse assistant. His records of Claude's earlier function calls use identifiers like `call #7`, and he needs to know what shape those records must take when he resends them.

In the Claude Messages API, such a call is a `tool_use` content block. It has an `id` matching `^[a-zA-Z0-9_-]+$`, so spaces and `#` are not allowed, an `input` map, and a `name` of 1 to 200 characters.

```json
{"type": "tool_use", "id": "call_7", "name": "check_stock", "input": {"sku": "A-100"}}
```

Three fields are optional: `cache_control`, `caller` and `toolset_name`. The last applies when the tool is a member of a toolset, a family of related tools; it names the family the member belongs to, with 1 to 64 characters matching `^[a-zA-Z0-9_-]+$`.